**Is this SPIRE config a typo? `trust_domain` and `jwt_issuer` name two different hosts.**

```text server.conf
trust_domain = "prod.example.com"
jwt_issuer   = "https://oidc-discovery.prod.example.com"
```

It's valid as written. For Workload Identity Federation with the Claude API, Anthropic does not require these values to share a hostname, because they are independent and do separate jobs.

The trust domain scopes the `sub` claim of a JWT-SVID, the signed identity token SPIRE issues. Here, SPIFFE IDs begin with `spiffe://prod.example.com`.

The issuer URL is the place from which Anthropic fetches signing keys. The hostname that does have to agree with `jwt_issuer` is the one in the OIDC Discovery Provider's `domains` list, so check that `oidc-discovery.prod.example.com` appears there.